**Inserting an emoji while typing in Claude Code**

There are two routes to an emoji in Claude Code's interactive input. If you know the name, write it out completely with a colon on each side, as `:name:`, and the emoji is inserted. If you know only part of it, type a colon plus at least two characters to bring up suggestions. Claude Code calls this feature emoji shortcodes, and its trigger character is `:`.